The Recon Agent, Outtake's cyber investigator on Claude, has an automated improvement loop, described in Anthropic's July 2026 article. When the agent finishes an investigation and reports that a tool it lacked would have helped, a separate coding agent reads the suggestion, writes the new tool, and builds a test scenario to try it. A human steps in only at the very end to judge whether the investigation improved. Jack Hayford, engineering lead for Outtake's agent platform, said: "We are the bottleneck, and when you build these long, complex agents, it's very important that the feedback loop be automated."